**As I understand it, the Light connector only lets Claude view financial reports and can't change them. Correct? And does it reach our ledger accounts?**

That understanding is mistaken. The Claude marketplace listing for Light, the finance platform for spend, bills, cards and accounting, says a connected user can ask Claude to "Run and edit financial reports scoped to your company." Editing is included alongside running, and the reports are limited to the user's company. On accounts, the Light connector lets you ask Claude to search the chart of accounts, which is the company's list of ledger accounts, and the tax codes. The connector's tools include `search_accounts`.